An engineer has spent months on a change to the Model Context Protocol (MCP) specification and assumes that finishing the text a few weeks before release will be early enough. A colleague warns him that the real cutoff comes much sooner.

The colleague is right, and the cutoff is called the soft freeze. SEP-3398, the MCP process proposal accepted on 2026-10-14, places it 2.5 months before release. At soft freeze, review closes and the scope of the release is frozen to proposals (SEPs) that are Final and merged. A proposal bound for that release has to meet both conditions by then: Final status and merged. For a late-March release, the milestone falls around mid-January, with the exact deadline given in the published release calendar. A proposal that is unfinished at that point moves to a later cycle.